A malformed session ID gets 400 Bad Request from the Claude Compliance API, not the 404 used for sessions that cannot be found. What counts as well-formed depends on where the session ran. An endpoint for a remote session (in the cloud) needs a `cse_` identifier, and an endpoint for a local session (on a user's machine) needs a `clls_` identifier.